Missing a complaint theme costs more than pulling in some irrelevant emails. On that reasoning, a Gmail search for customer complaints should use a wide list of keywords, and theme extraction, the sorting of customer feedback into recurring topics, should then separate the signal from the noise. Anthropic's Small Business plugin gives Claude this guidance in its review-reputation skill.